Twenty-four tools share a single naming prefix, `opusclip_`, on the tool list of one Claude marketplace plugin for clipping long videos into short ones. Among them are these:

```
opusclip_whoami
opusclip_get_usage
opusclip_list_brand_templates
```

The prefix matches the plugin's name, OpusClip, and it appears on all 24 tools in the list.